**We update our agent often. How do I make a Managed Agents session in Go use one exact version of it?**

Claude Managed Agents agents are versioned, and an update that changes an agent creates a new version. To pin a session, use the typed variant of the `Agent` union in `anthropic.BetaSessionNewParams`, giving both the ID and the version:

```go
Agent: anthropic.BetaSessionNewParamsAgentUnion{
    OfBetaManagedAgentsAgent: &anthropic.BetaManagedAgentsAgentParams{
        ID:      agent.ID,
        Version: anthropic.Int(agent.Version),
    },
},
```

`ID` is assigned directly, while `Version` is wrapped in `anthropic.Int`. Pass the params to `client.Beta.Sessions.New`. The field name depends on your release of Anthropic's Go SDK: 2.16.0 and earlier call it `OfBetaManagedAgentsAgents`, with a trailing "s". The union also has an `OfString` variant that takes only the agent ID.